Cutting the firmware down to `ble_bridge.cpp` and the JSON parser is one suggested way to turn Anthropic's ESP32 desk pet into a device of one's own. The other suggestions change the hardware: a Pi Pico W in place of the M5Stick, an e-ink panel in place of the ASCII pets, or a 3D-printed shell around the device. All four are listed as things to do in a fork by the CONTRIBUTING.md of the GitHub repository anthropics/claude-desktop-buddy.